**Q: If a company name resolves in S&P Global's data, can I assume the business is still running and worth including in a funding digest?**

No, resolving is not proof that a company is still active. The funding-digest skill in the partner-built S&P Global plugin (anthropics/financial-services repository) warns that defunct companies still resolve in S&P Global's data but will never have new activity. Its example is Convoy, which shut down in October 2023. The skill's reference file, `references/sector-seeds.md`, flags these defunct companies, and Claude is told to check that file before including a company in the digest.